Moving a declined Claude request to a second model means that the first model's prompt cache can't come along, since each cache is tied to one model. The retry therefore writes the conversation into the cache of the model that takes over. To have the previously cached part of the conversation charged at the cache read price, which varies by model, Claude Platform offers fallback credit.